**The worker: a new program after a switch**

The worker is a program you run for a self-hosted sandbox in Claude Managed Agents (beta). It carries out the agent's bash and file tool calls on your machines, sends each result back, and can also serve custom tools. A cloud environment leaves you nothing to operate, so the worker is a new piece when you switch. On Claude Models on Google Cloud (Anthropic managed), you write your own worker instead of running a prebuilt worker.